# Design Note: Conventions for a Shared Agent Skill Library

Our team maintains a collection of Agent Skills for Claude, each defined by a `SKILL.md` file with a `name`, a `description` and a body of instructions. This note assigns a job to each part.

**Names follow one pattern.** Mixed styles within a collection are to be avoided. Holding to a single pattern makes it easier to cite a Skill in docs or chat, grasp its function from the name, sort and search the set, and keep the library cohesive.

**The description handles selection.** Discovery depends on this field, and each Skill gets just one. Because Claude may be choosing among 100+ Skills, the text must be specific, carry key terms, and explain both the Skill's function and the situations that should trigger it. Entries like `Processes data`, `Helps with documents` and `Does stuff with files` are too vague to accept. These two serve as models:

```yaml
description: Generate descriptive commit messages by analyzing git diffs. Use when the user asks for help writing commit messages or reviewing staged changes.
```

```yaml
description: Analyze Excel spreadsheets, create pivot tables, generate charts. Use when analyzing Excel files, spreadsheets, tabular data, or .xlsx files.
```

**The body handles implementation.** The description tells Claude when to select a Skill, and the rest of `SKILL.md` explains how to do the work. Under progressive disclosure, meaning detail is brought in as it is needed, the file works as an overview. Authors should picture an onboarding guide's table of contents that directs Claude to detailed materials at the point a task requires them.